An administrator at a research lab notices that the list of registered clients on her MCP (Model Context Protocol) server's authorization server keeps getting longer as colleagues link it to Claude. She suspects a bug.

The growth is expected if the custom connector uses **Automatic registration (DCR)**, shown as **Register automatically** in some forms of Claude's **Add custom connector** dialog. This **OAuth client** option has Claude use Dynamic Client Registration to register OAuth clients with the server as users connect. It works with most servers, and it adds client registrations over time.

The same setting offers two alternatives. **Claude's OAuth client (CIMD)** is the recommended option, where the server reads Claude's details from a document Anthropic hosts, provided the server supports that method. **Your own OAuth client** takes a client ID she registers herself. Unless the server's documentation says otherwise, the option Claude selected should stay.